**Q: First time in the Claude Cookbooks repo! If I want to try one of the Capabilities guides, where do I begin, and do I have to hunt down datasets myself?**

Navigate to the directory of the guide you want, inside `capabilities` in anthropics/claude-cookbooks, and follow the instructions in its `guide.ipynb` file. There is no need to find datasets elsewhere. Each Capabilities guide is self-contained and includes all the code, data, and evaluation scripts needed to reproduce its examples and experiments. The repository's main README adds that you'll need a Claude API key to make the most of the cookbook's examples, and that the code examples are primarily written in Python.